**Q: The team that owns our model gateway won't support streamed calls. What's the full checklist, in order, for running self-hosted Claude Managed Agents without streaming?**

There are three steps:

1. Raise the read timeouts of the model gateway and of its proxies so that they match `limits.model_call_timeout`. That limit is 20 minutes by default.
2. If the server uses a provider other than `gateway`, remove the settings that `gateway` doesn't accept, such as `inference.model_fallback`, and then switch to the `gateway` provider. The server won't start if those settings remain.
3. Set `inference.gateway.streaming` to `false` and apply the change.

A server that already uses the `gateway` provider skips the second step and needs only the timeouts and the streaming setting.